**Why Claude can read Microsoft 365 content but not change it**

A Claude for Government member may find that Claude Desktop reads Outlook mail and OneDrive files but can't send a message, add an event or replace a file. The Microsoft 365 connector stays read-only when no write permission is selected. An administrator changes that on the Config page by opening the **Microsoft 365** card and selecting one or more write permissions under **Access**. A write permission alone won't enable sharing links, page publishing or SharePoint list edits, because each of those also depends on its **Optional tools** choice (Claude Desktop 19.9903.0 or later).